**Incident review: a repository vanished from a Claude Tag Bundle overnight**

*Context.* A platform team drives the Claude Tag API (beta, header `experimental-claude-tag-2026-10-21`, Claude Enterprise organizations only) from a nightly script. The script pushes a checked-in file of repository names to Update Bundle Repositories.

*What happened.* On Tuesday afternoon an admin gave the Bundle write access to `acme/billing` in claude.ai. That night the script sent its usual body:

```json
{ "repositories": ["acme/api", "acme/web"] }
```

By morning `acme/billing` was gone from the Bundle's write access list.

*Cause.* The endpoint has no notion of appending. Any list in the request replaces the stored one, disregarding order, letter case, and repeats, and every entry absent from it is removed, even one that a person added in claude.ai. The read-only list was untouched, because `read_only_repositories` wasn't in the body and an omitted list changes nothing. An empty list or `null` would have cleared it.

*Running sessions.* The removal wasn't confined to new work. Repository updates also reach sessions that are already running, but not immediately.

*Fix.* The script now calls Get Bundle Repositories first and merges the entries to keep into its own copy before sending:

```json
{ "repositories": ["acme/api", "acme/billing", "acme/web"] }
```

That read is cheap to handle. One response carries both `repositories` and `read_only_repositories`, with no pages to follow. Each list arrives sorted by Unicode code point with case ignored, so the team sorts its file the same way for readable diffs. A repository with write access shows up in the write access list only, so the merge code doesn't look for it among the read-only entries.